Large datasets, long collections of examples and full API documentation can all be packaged for Claude without crowding its context window. The reason is that a file consumes context only from the moment it is accessed, so unused material carries no penalty in context. On Claude Platform this holds for files bundled in an Agent Skill, and it is why the content of a Skill has no practical limit.